**Parts of the `anthropic-org-` label**

`anthropic-org-<ORGANIZATION_UUID>` is the label key that links a Google Cloud KMS key to an Anthropic organization for Claude's customer-managed encryption keys (CMEK), and its value is `true`. The placeholder stands for the Anthropic organization ID, written in lowercase and without the `org_` prefix. Copy the ID from the Organization page in Claude Console settings, or, in claude.ai, from **Organization and access** under **Organization settings**.

```text
anthropic-org-<ORGANIZATION_UUID>=true
```